A developer at an investment research shop, Hana, has polished her prompt wording many times, but summaries of very long filings still fall short. The Claude Cookbook guide "Summarization with Claude" (August 7, 2024) lists two levers beyond wording among its steps for iterative improvement. One is to experiment with different chunking strategies for long documents, that is, different ways of splitting the text into pieces before Claude summarizes it. The other is to implement post-processing steps, which work on the summary after Claude returns it, to enhance its quality. Both sit in the same improvement cycle as analyzing results from Promptfoo, an open source LLM evaluation toolkit, so Hana can try a new chunking approach or a post-processing step and evaluate again to see the effect.